**My agent only finds out halfway through a task that it needs an issue-tracker MCP server. Do I have to start a fresh conversation?**

No. The Claude Messages API lets you add an MCP server partway through a conversation, as a beta capability. It takes two beta names: `inline-tools-2026-09-15`, plus an MCP connector header that supports pinned tool lists, meaning `mcp-client-2026-09-15` or `mcp-client-2026-11-21`. The older `mcp-client-2025-11-20` does not support pinning. Over HTTP, separate the names with a comma:

```
anthropic-beta: mcp-client-2026-09-15,inline-tools-2026-09-15
```

In the Python SDK, list both in the `betas` argument of `client.beta.messages.create`. The rule about MCP headers is unchanged: include only one `mcp-client` name, and choose one that your platform accepts.